# How to give developers a hostname for the Claude apps gateway on AWS

These steps follow a full `terraform apply` of the ECS Fargate module in `examples/gateway/aws/terraform` of `anthropics/claude-code`. The gateway sits behind an internal Application Load Balancer (ALB), and `gateway.yaml` holds `public_url`, the internal address chosen before the image was built.

1. Read the two ALB outputs:

```bash
terraform output alb_dns_name
terraform output alb_zone_id
```

2. In a Route 53 private hosted zone, create an alias from the host of `public_url` to the ALB, using those two values. Developers then have a privately resolvable name. Your own name is needed because the ALB's `*.elb.amazonaws.com` name can't carry your ACM certificate.

3. Open the Okta OIDC web app, which is the identity provider registration for the gateway, and register `<public_url>/oauth/callback` on it.

4. Confirm that `public_url` in `gateway.yaml` matches the host you aliased in step 2.

Two properties of the load balancer affect the clients that connect to this name. Its listener pins the policy `ELBSecurityPolicy-TLS13-1-2-2021-06`, so TLS 1.0 and TLS 1.1 are not accepted. It is also IPv4 only, set with `ip_address_type = "ipv4"`. The module avoids dual-stack because a dual-stack internal ALB publishes AAAA records in a public range, and the private-network check in the Claude Code CLI's `/login` rejects them.